# Worked example: tracing one streamed response with extended thinking

The Claude Cookbook streams a scheduling puzzle to Claude Sonnet 5.5 through the Anthropic Python SDK, with extended thinking returning a summary of the model's reasoning. The condensed version below branches on four event types: `content_block_start`, `content_block_delta`, `content_block_stop` and `message_stop`.

```python
import anthropic

client = anthropic.Anthropic()
puzzle = (
    "Five talks (A, B, C, D, E) must be scheduled in five consecutive slots. "
    "Constraints: A comes before C; B is not adjacent to D; E is neither first nor last; "
    "C is immediately before or after E; D comes before A. "
    "List every valid ordering and explain how you know there are no others."
)

with client.messages.stream(
    model="claude-sonnet-5-5",
    max_tokens=16000,
    thinking={"type": "adaptive", "display": "summarized"},
    output_config={"effort": "xhigh"},
    messages=[{"role": "user", "content": puzzle}],
) as stream:
    for event in stream:
        if event.type == "content_block_start":
            current_block_type = event.content_block.type
            current_content = ""
        elif event.type == "content_block_delta":
            if event.delta.type == "thinking_delta":
                print(event.delta.thinking, end="", flush=True)
                current_content += event.delta.thinking
            elif event.delta.type == "text_delta":
                print(event.delta.text, end="", flush=True)
                current_content += event.delta.text
        elif event.type == "content_block_stop":
            if current_block_type == "thinking":
                print(f"\n[Completed thinking block, {len(current_content)} characters]")
        elif event.type == "message_stop":
            print("\n--- Message complete ---")
```

In the recorded run, Claude Sonnet 5.5 at effort `"xhigh"` produced output in three stages. A thinking block opened first, streamed its summary and closed with the report of 777 characters. A text block followed, listing the three valid orderings: D A C E B, D A B E C and D A E C B. The message then completed.

The `current_content` variable is an accumulator: it starts empty at each new block, and every printed piece is added to it. That is why its length at the first stop event described the thinking block alone.

Read the 777 carefully. It is the character length of a summary, because `"display": "summarized"` returns only a condensed account of the reasoning. On Claude Sonnet 5.5, the usage figure `response.usage.output_tokens` covers the full thinking together with the final answer, so the summary's size does not reveal how many thinking tokens the request consumed.